**Chunking prose for RAG**

Most prose chunks well for Retrieval Augmented Generation (RAG) when the document is divided at sentence boundaries, since the resulting pieces balance context and meaning. The same method can run into trouble on code and on technical documents, where periods may appear in unexpected places. In Claude Academy's "Claude with Amazon Bedrock" course, this approach goes by the name sentence-based chunking.